**Q: How long is the identity token from Claude Tag good for? Our servers' clocks drift a little, and I'm wondering how much slack my verifier can give.**

A: A Claude Tag identity token, the short-lived token that Claude presents to your OAuth 2.0 authorization server in exchange for an access token, expires 10 minutes after it's issued. Your authorization server should check the token's `exp` (expiry) claim. For drifting clocks, allow up to 60 seconds of clock skew in that check, and treat 60 seconds as the ceiling when you configure your verifier. The 10 minutes apply to the identity token, which is separate from the access token your server returns; Agent Proxy holds that one only until it expires.